**The Start session button on a suggested task**

**Start session** is a button on tasks that Claude suggests in the Claude Desktop Code tab. It belongs to the current layout, where the environment selector is under the prompt box, and it appears in local, SSH, and cloud sessions. Clicking it runs the suggested work in a separate session. To change that session's environment, model, worktree, or permissions, click **Options** first. When you start from a local or SSH session, the new one uses the same environment by default and appears under the original in the sidebar.